**Q: Which request parameters go on a subagent call in the Claude orchestration mode example? I thought deep effort needed a beta header.**

Effort set at the top level of a request needs no beta header. The Python example sends every subagent request through the `anthropic` SDK's streaming helper and collects the complete message at the end:

```python
with client.messages.stream(
    model=model,
    max_tokens=64000,
    system=subagent_system,
    output_config={"effort": EFFORT},
    tools=[BASH_TOOL, REPORT_TOOL],
    messages=messages,
    timeout=REQUEST_TIMEOUT_SECONDS,
) as stream:
    response = stream.get_final_message()
```

Each request allows up to 64000 output tokens. `EFFORT` is the constant the main loop also uses, `"xhigh"` in the example with `claude-opus-5-6`, so subagents work at the main loop's effort level. Budget accordingly: one request can spawn many subagent conversations, which multiplies token usage.